**Q: If I resize the window in the Zoom Qt sample, the video keeps its proportions and stays in the middle, doesn't it?**

It does. In the Zoom plugin's SDK wrappers guide, `QtVideoWidget::paintEvent` locks the mutex that guards the stored frame and draws only when that frame is not null. The image is scaled to the widget's `size()` with `Qt::KeepAspectRatio` and `Qt::SmoothTransformation`. Centering comes from halving the leftover width and height, and `QPainter::drawImage` paints the result at that position.

```cpp
QPainter painter(this);
QMutexLocker lock(&m_mutex);

if (!m_currentFrame.isNull()) {
    QImage scaled = m_currentFrame.scaled(
        size(), Qt::KeepAspectRatio, Qt::SmoothTransformation);

    int x = (width() - scaled.width()) / 2;
    int y = (height() - scaled.height()) / 2;
    painter.drawImage(x, y, scaled);
}
```